A screen-shared onboarding call at a sports statistics company leaves an odd trace. The IT manager showed a new hire the company's encryption key on claude.ai without changing anything, yet AWS CloudTrail recorded four access-denied errors from that moment.

Those entries are expected. On Claude Platform and Claude Enterprise, Anthropic checks a customer-managed encryption key (CMEK) on three occasions: when someone verifies it, when someone attaches it to a workspace, and when someone views it on claude.ai. Looking at the key counts the same as the other two actions.

Every check writes four expected access-denied errors to CloudTrail, so one viewing accounts for exactly what the manager saw. A verification followed by an attachment would account for eight.